**Q: I'm new to this. When I run `/debug` from Anthropic's Engineering plugin, what is Claude supposed to work out before it starts hunting for a cause?**

The first step of the `/debug` skill is called Reproduce, and it has three tasks. Claude is told to understand the expected behavior versus the actual behavior, to identify the exact reproduction steps, and to determine scope. Scope is framed as two questions: "when did it start? who is affected?" This step comes ahead of the other three in the knowledge-work-plugins skill, which are Isolate, Diagnose, and Fix. The expected behavior, actual behavior, and steps also appear in the Reproduction part of the Debug Report that the skill produces.